Whether a Claude Code subagent could start subagents of its own changed twice in July 2026. On July 21, version 2.1.217 turned nesting off by default. Three days later, on July 24, version 2.1.219 permitted nested subagents up to depth 3 by default, where the limit had been 1. Users who wanted no nesting after that update set the depth variable to 1, written as `CLAUDE_CODE_MAX_SUBAGENT_SPAWN_DEPTH=1`.